**Q: Which CFR parts does option 1 of the compliance statement cite in the anthropics/healthcare clinical-trial-protocol skill?**

The first of the skill's two template Statements of Compliance says that the trial will be carried out in accordance with International Conference on Harmonisation Good Clinical Practice (ICH GCP) and the US Code of Federal Regulations (CFR) applicable to clinical studies. It lists them as "45 CFR Part 46, 21 CFR Part 50, 21 CFR Part 56, 21 CFR Part 312, and/or 21 CFR Part 812".

That template also addresses training. It states that investigators funded by the National Institutes of Health (NIH), and clinical trial site staff responsible for the conduct, management or oversight of NIH-funded clinical trials, have completed Human Subjects Protection and ICH GCP Training.